**Logging the full API request and response from an agent**

*I need the raw JSON my Claude Agent SDK agent exchanges with the model, uncut. Possible through OpenTelemetry?*

Yes, with `OTEL_LOG_RAW_API_BODIES`. It exports the full Anthropic Messages API request and response JSON as `claude_code.api_request_body` and `claude_code.api_response_body` log events. The value picks the mode:

- `1` puts the bodies inline in the events, truncated at 60 KB by default.
- `file:<dir>` writes untruncated bodies to disk and puts a `body_ref` path in the event.

For uncut JSON, use the `file:<dir>` form. Bodies can include the entire conversation history, with extended-thinking content redacted, so leave the variable unset unless your observability pipeline is approved to store the data your agent handles.